**Comparison: rich data and thin data in Common Room's `generate-account-plan` command**

The plan that Claude is told to write under `generate-account-plan` depends on how much data Common Room holds for the account. The command is part of the partner-built Common Room plugin in Anthropic's anthropics/knowledge-work-plugins repository. Its full template contains an Executive Summary, Account Overview, Stakeholder Map, Engagement Analysis, Recent News, Opportunities, Risks and Prioritized Action Items.

| | Rich Common Room data | Thin or sparse Common Room data |
|---|---|---|
| Web search | Skipped, unless the user requests it | Run as a supplement |
| Recent News section | Present only if a search was run | Lists search findings with sources and dates |
| Length of plan | Full template | Abbreviated, covering only sections with real data |
| Stakeholder Map, Engagement Analysis, Opportunities, Risks | Filled in from the data | Omitted entirely where no data supports them |

Web search has two triggers, thin data and a user's request. When it runs, Claude looks for company news from the last 30 days about funding, acquisitions, product launches, leadership changes and competitive moves.

For sparse accounts the command says, "Do not generate a full account plan from minimal input." It reasons that a brief, honest plan with its gaps clearly noted is far more useful than one that looks comprehensive but is built on fabricated details.

Both columns share one rule. Claude is to ground every insight in actual data, and to state explicitly where data is thin or unavailable.